**I believe you can drop an argument into the middle of a file path in a Claude Code plugin command, so one command picks the config for whichever environment I name. Am I right?**

You are. The "Configuration-Driven Deployment" pattern in the plugin-dev command-development skill, part of Anthropic's claude-plugins-official repository, loads an environment-specific config file dynamically by placing the first argument, `$1`, inside the path of an `@` file reference. The example is `commands/deploy.md`:

```markdown
---
description: Deploy application to environment
argument-hint: [environment]
allowed-tools: Read, Bash(*)
---

Deployment configuration for $1: @${CLAUDE_PLUGIN_ROOT}/config/$1-deploy.json
```

The environment name that the user supplies fills in the start of the filename, and `${CLAUDE_PLUGIN_ROOT}` keeps the path to the plugin's `config` directory portable. The prompt later tells Claude to execute the deployment to that environment using the loaded configuration.